**Headless Claude Code reloads my mod whenever I edit its files. Is that new, and can I stop it?**

The behavior arrived in Claude Code 2.1.321, which changed headless sessions to reload mods in `.claude/skills` when their files change. An edit to such a mod is picked up by the headless session through that reload. To turn it off, set this variable:

```
CLAUDE_CODE_PLUGIN_DIR_WATCH=0
```

With the variable at `0`, headless sessions don't reload mods in `.claude/skills` when their files change.